# Worked example: undoing a `/code-review --fix` run in Claude Code

A developer in a Claude Code terminal session asks Claude to edit `cart.ts`, then requests a review with fixes:

```text
/code-review --fix
```

The `--fix` flag asks Claude to apply the findings to the working tree after reviewing. Had she left it off, the review's instructions would have asked for a report only. In both cases any edit passes through her permission mode, so she may be prompted to approve changes.

Because this is a terminal session, the review runs as a background subagent. It has a separate context window, so her conversation stays uncluttered and she carries on working. When the review completes, its findings arrive in the conversation. The fixes have touched two files: `cart.ts` and `pricing.ts`.

She dislikes the result and runs `/rewind`. Afterward `cart.ts` is restored, but `pricing.ts` still contains the review's edit.

The reason is that `/rewind` depends on the session's checkpoints, and a background review applies its `--fix` edits outside them. After such a review, `/rewind` brings back only files that Claude had already edited in the conversation. `cart.ts` qualifies, since Claude changed it earlier at her request. `pricing.ts` does not, so she has to revert it with git.

A review that runs in the foreground behaves differently. It edits the working tree during your own turn, and `/rewind` therefore restores its edits as usual.

To see the findings before anything is applied, she could run plain `/code-review`, read the report when it arrives, and then ask Claude to fix what it found.